An overall accuracy figure does not show whether a Claude ticket router serves each set of customers equally well, so two criteria split the results. Across all customer groups, routing accuracy should stay consistent to within 2–3 percent, checked by auditing routing decisions regularly; this criterion is bias mitigation. For tickets written in non-primary languages, accuracy should fall by 5–10 percent at most, a limit that belongs to the criterion named multilingual handling.